**Keeping tokens out versus taking them out: timing in Claude Platform tool use**

A token can be stopped before it enters Claude's context window, or removed after it has done its work. Three Claude Platform features differ on this point.

Tool search acts before entry, on tool definitions. A developer adds this setting to each definition that should wait:

```json
"defer_loading": true
```

The developer also adds a tool search tool, and Claude discovers deferred definitions on demand. An agent with 50 schemas therefore avoids loading all 50 upfront. The price is one extra turn for the lookup, a small delay compared with the large cut in baseline context usage. The feature fits toolsets of 10 or more in which most tools sit idle on any particular turn.

Programmatic tool calling also acts before entry, but on results. In ordinary tool use, each call produces a `tool_use` block from Claude and a `tool_result` block in reply, and five calls mean five roundtrips. With programmatic tool calling, Claude emits one script that invokes all five functions from within Anthropic's code execution sandbox. The intermediate results never become part of the conversation history, so there is nothing to clean up later.

Context editing acts after entry. Some results are useful when they arrive and stop being useful afterward, and a long agent loop might gather hundreds of them. Context editing removes those old `tool_result` blocks from the history. The time to add it is when individual conversations begin running long enough that their early results have become irrelevant.